**Q: Our company wiki has an MCP server, but it only runs on our internal network. Is there any way for Claude to search it?**

Yes, with an MCP tunnel. A tunnel gives Claude a path to a Model Context Protocol (MCP) server that runs inside your private network. Your case is a typical one: the knowledge base is internal, its MCP server is private, and you want Claude to search it. The server can stay private, because the tunnel supplies the route to it.

MCP tunnels are available in Claude Enterprise, for organization members who work in claude.ai. On Claude Platform, where you build apps and agents with the Messages API or Claude Managed Agents, they are in research preview and you need to request access.